The Zoom Server-to-Server OAuth token request, as shown in the Zoom plugin's Authentication Guide, is a POST to `https://zoom.us/oauth/token`. Its `Authorization` header uses the Basic scheme with the base64 encoding of the client ID and client secret joined by a colon. The content type is `application/x-www-form-urlencoded`, and the body sets the grant type to `account_credentials` along with the account ID.

```bash
curl -X POST "https://zoom.us/oauth/token" \
  -H "Authorization: Basic $(echo -n '{clientId}:{clientSecret}' | base64)" \
  -H "Content-Type: application/x-www-form-urlencoded" \
  -d "grant_type=account_credentials&account_id={accountId}"
```